Two engineers at a travel-booking startup share one config file for the service that matches traveler questions to help articles. The file hard-codes `ai.mongodb.com` as the host. One engineer created an ordinary model API key in MongoDB Atlas, and the other created a key scoped to a geography. They want to know whether a single host serves both.

It does not. The service gets embeddings, numeric representations of text for semantic comparison, from Voyage AI by MongoDB, since Anthropic offers no embedding model. Voyage AI model API keys from Atlas work with `ai.mongodb.com`, with one exception: a key scoped to a geography uses that geography's endpoint.

The ordinary key can therefore call the Atlas Embedding and Reranking API at `https://ai.mongodb.com/v1/embeddings`. The geography-scoped key has to be paired with its own geography's endpoint, so the host belongs in per-key configuration.